TestChimp MCP, the Claude marketplace listing for TestChimp's QA platform for coding agents, provides Claude with a set of named tools. Three of them begin with "create": `create-issue`, `create-test-scenario` and `create-user-story`. The tool list also contains `get-issue-details`, `fetch-execution-report`, `get-execution-history`, `get-api-operation-detail` and `compare-perf-to-baseline`. These eight are part of a longer list on the same page.